An HR researcher studying workplace technology wants a sign that staff have truly taken to a tool, beyond login counts. He asks whether employees anywhere carried a work AI assistant into their lives outside the office.

Anthropic's financial services guide to building autonomous AI agents describes this happening at Norwegian Bank Investment Management (NBIM), which manages Norway's sovereign wealth fund and deployed Claude to all 700 employees. According to the guide, the cultural transformation there has been so complete that employees now bring Claude home. They use it for personal tasks, and even to help their children with schoolwork. The guide presents this as impact extending beyond metrics such as conversation counts. The researcher can record it as the guide's evidence of cultural change at NBIM: use that continued after the working day ended.